Nadia, a technical writer, wants to pass a file from her laptop to a service that she has connected to her coding assistant, and to keep a file that the service offers back. Claude Code 2.1.354 added both directions. It can send local files to connectors that support it, and Claude asks before the first file goes to each connector. It can also save files that connectors offer, which land in `connector-downloads` under `~/.claude/projects`.

Sending and saving both work in the terminal, VS Code and the desktop app, but not with `-p`. Nadia's company is on a Team plan, which adds one step: on Team and Enterprise, an owner has to turn on File transfers.